Backend developer Jonas set `CLAUDE_CODE_DISABLE_FEATURE_FLAGS` and then found that a tool he relied on in Claude Code had disappeared. He connects through the Anthropic API and would like to keep the variable.

The missing piece is the advisor tool. It depends on feature flags that Claude Code fetches from Anthropic, so it is unavailable when fetching is off. On the Anthropic API there is a way back:

```bash
export CLAUDE_CODE_ENABLE_DEPRECATED_ADVISOR=1
claude
```

With that variable set, Jonas can use the advisor tool despite fetching being off.

Two providers have their own exception. On Claude Platform on AWS and on Claude Models on Google Cloud (Anthropic managed), the advisor tool remains usable without fetching, provided Claude Code is v2.1.300 or later.